**Q: We've piled up five MCP servers on one agent over time. How should I clean this up in Claude Managed Agents?**

Start by removing every server the agent doesn't use. For those that remain, set `default_config.enabled` (java, php: `defaultConfig.enabled`; csharp, go: `DefaultConfig.Enabled`) to `false` and enable tools by name. An MCP toolset in Claude Managed Agents (beta) enables every tool its server exposes by default, so without this step a tool the server adds later would be on.

Then review the tools that write. If the agent reads MCP results or repository files, put the `always_ask` permission policy on an MCP tool that writes in either of two cases: you cannot undo its changes, or text in a tool result should not be enough to make it run.